**Review Questions: Claude Marketplace Products and Partner Procedures**

**What appears on Claude Marketplace's "Agents and products" page, and how can customers pay?**
The page carries Claude-powered software products from Anthropic's partners. Payment takes one of two forms: a Claude Marketplace purchase, or linked billing, in which Anthropic bills the customer directly for Claude usage inside the product.

**Which listed product addresses phishing?**
Doppel does. Its listing describes an agentic social engineering defense platform that stops phishing aimed at people and at AI agents.

**How do the Cyera and Runlayer listings differ?**
Cyera's listing is about securing AI agents starting from the data layer. Runlayer's is about discovering, securing, and managing AI clients across an enterprise.

**What does Tines 3B say it does?**
According to its listing, it lets organizations build, deploy, and operationalize AI software securely, with visibility and control across the enterprise.

**How does a partner's product get onto the page?**
The partner submits it, and Anthropic's team reviews its eligibility. Listings go to Claude-powered products built for enterprise customers' needs.

**What must a partner do to offer linked billing?**
Linked billing is in beta. The partner starts with the docs, then creates an OAuth app in the Claude Console.

**Does that OAuth app go live immediately?**
Anthropic reviews it first, unless the partner's organization has invoiced billing.